A bootstrap endpoint or token-exchange service may require the token's `aud` claim to match an app registered in the customer's own tenant. The Claude Office add-in's default token does not meet that, since it is requested as Anthropic's multi-tenant app and carries that GUID. The fix is the manifest setting `graph_client_id=<your-app-guid>`. Two limits remain: the Bearer is still an ID token without an `scp` claim if nothing else is set, and `/claude-for-msft-365-install:consent` handles only Anthropic's default app.